SDK tracing and API tracing, the two forms of OpenTelemetry tracing on Claude Platform, share a common core. Each one captures Messages API requests, Message Batches API requests, Sessions API requests, and token usage. SDK tracing comes from the Anthropic SDK and API tracing comes from the Claude API. Using the two together captures these four items as well.